Jamal, a junior at a historically Black university, has a career fair next month. He has never worked in the kind of role the visiting companies offer, and he would like to try the job before he talks to a recruiter about it.

Some employers make that possible through Skillfully, whose job simulations are powered by Claude. Major employers such as Bloomberg use Skillfully for campus recruiting at HBCUs (historically Black colleges and universities) and other diverse institutions. They give candidates access to simulations ahead of recruiting events, so a student can experience a potential role firsthand and receive constructive feedback. Anthropic's case study says this makes the experience more inclusive and helps surface talent that traditional resume screening might miss.